**Budgeting worst-case latency for our agent runs. If an MCP server that we wrap locks up and we haven't configured any limit, how much dead time should I plan for?**

Plan for 325 seconds on a Python or Go worker and roughly a minute on a TypeScript worker. Those figures apply to Claude Managed Agents (beta) when a self-hosted worker, the process on your own host that claims and runs sessions, wraps an MCP server and its MCP client has no timeout. In that setup nothing converts a hung call into an error tool result except a backstop. Python and Go rely on the worker's tool call limit, and TypeScript relies on the MCP SDK's default request timeout. A timeout on the MCP client is what keeps a hung call from depending on those backstops.